Running Reply.io outreach from inside Claude, with no need to open the Reply.io dashboard, is the purpose of one plugin in the Claude marketplace. Once a Reply.io account is connected, the user can build sequences, manage contacts, approve Jason AI SDR drafts and track performance through Claude. That plugin is Reply.io MCP for Claude, and its listing shortens the name to Reply MCP.